Picture two runs of a vulnerability-detection eval for a Claude application. One errors on every input, while the other examines each input and reports "no vulnerabilities found." A grader that maps empty, crashed, truncated or unparseable output to the same label as a stated negative scores both runs identically. The flaw can appear in any detection, classification or retrieval eval that accepts "none" as correct. The principle that guards against it is that "no answer" is not "negative answer."